An identity engineer at a shipping company wants Claude Desktop to always use the Microsoft authentication broker. The company delivers Claude Desktop settings through a Claude apps gateway, and he is ready to push the change on Monday, although a third of the staff still run older builds of the app.

The setting is `microsoftAuthBroker`, placed in the `desktop` block of a gateway policy:

```yaml
desktop:
  microsoftAuthBroker: required
```

Pushing it now would backfire on the older machines. Claude Desktop releases that predate the `required` value read it as `disabled`, which is the opposite of his intent. He should set it only after every member's Claude Desktop supports the value, so the app rollout comes first and the policy change second. The gateway has its own condition too: the `required` value needs Claude Code v2.1.281 or later on the gateway server.